**Wait, repair, or escalate: choosing a response to Safety Cases API errors**

Several errors from the Safety Cases API call for one of three actions. "Message read" below means a request to read a flagged message.

**Wait and retry when:**

- A request returns 429 or 503. On Claude Platform on AWS or Claude Models on Google Cloud (Anthropic managed), also bring message reads inside their rate limit.
- Only some message reads return 404. Compare the request with the limits on message reads first, then try later, since this error can be temporary. If the message never becomes readable, the next step is to investigate it another way.

**Repair something of yours, then retry, when a message read returns 400.** Look at `error.details.error_code`. The code `storage_bucket_unreadable` sends you to your bucket, and `cmek_key_disabled` sends you to your customer-managed key. With `customer_storage_refusal_unattributed`, one of the two refused the read and Anthropic can't determine which, so examine the key and the bucket.

**Escalate to your Anthropic account team when:**

- That 400 continues after you have fixed the cause.
- Every message read returns 404 and keeps doing so after you have checked the limits on message reads and tried again later. On Claude Platform, also confirm before escalating that you are sending an access token for flagged messages.

For the organization-wide 404, raise two possibilities with the account team. Anthropic may not have turned on message reads for your organization. Alternatively, your organization may have lost Anthropic's approval to turn off Anthropic Human Review.